**Worked example: a reference list that resolves cleanly**

Suppose a researcher is reviewing a biomedical manuscript and has its reference list, in which every entry gives a title and a DOI (an identifier for a scholarly work). She is using Scholar Sidekick, an MCP plugin from the Claude marketplace. The plugin resolves scholarly identifiers into structured bibliographic metadata, formats citations, exports references, and runs checks for retraction, open access and citation verification.

**First request.** She pastes in the DOIs and asks for an exportable bibliography. An assistant can complete this in one prompt by chaining three Scholar Sidekick tools, going end to end from raw IDs to the exported result:

```
resolveIdentifier → formatCitation → exportCitation
```

Assume that every DOI resolves.

**What that result leaves open.** Successful resolution does not show that the manuscript's references are genuine. According to the Scholar Sidekick listing, Topaz et al. (Lancet 2026) documented a dominant fabrication pattern of "real DOI + invented title", which simple identifier resolution cannot catch. An entry of that kind could sit in her list even though its DOI resolved.

**How common it is.** The listing attributes to the same study the figure that, in early 2026, 1 in 277 biomedical papers contained at least one fabricated reference. The figure counts papers, not individual references.

**Second request.** She asks the assistant to run `verifyCitation` on the entries, one citation at a time. The tool compares each title as the manuscript cites it with the record resolved at that entry's DOI.